**The Configure SAML tab in the Okta app for Claude**

The Configure SAML tab is where an admin enters the SAML settings of the Okta app used for Claude single sign-on (SSO) on Team plans, Enterprise plans, and Console organizations. These four fields are set there:

- Single sign-on URL (ACS URL): copied from the WorkOS setup flow
- Audience URI (Entity ID): copied from the WorkOS setup flow
- Name ID format: EmailAddress
- Application username: Email

The WorkOS setup flow is the SSO setup started in Claude's Identity and access settings.